**Q: Where does Claude fit at an insurer?**

Anthropic's guide "Claude for the financial industry" describes insurance work as a mix of structured data and unstructured documents, much of it in regulated filings. For that setting, Anthropic says Claude can improve accuracy across the books, from filing accuracy to effective tax rates and recon (reconciliation) error rates.

The guide names three insurance use cases: actuarial workbook review, preparation of regulatory filing slides, and scenario and liability modeling. Like its examples for other financial sectors, these are meant as illustrations and not as a complete list.